Confidence decides how a proposed addition to workplace memory is handled: a high-confidence item is offered for direct addition, while a low-confidence item comes as a question. The proposals cover people, projects and topics that memory does not yet contain, each shown with its mention frequency and context, plus suggested cleanup of existing entries. Claude produces them when a user runs `/productivity:update --comprehensive`, the deep-scan mode of the `update` skill in Anthropic's productivity plugin (anthropics/knowledge-work-plugins).